**The `tool_result` block in the Claude Messages API**

`tool_result` is the content block that returns a tool's output to Claude. It belongs in a message with the `user` role, and its `tool_use_id` must match the `id` of the `tool_use` block in which Claude made the call. In this Python snippet, `tool_use` is that earlier block, and the dict `result` is serialized to a JSON string for `content`:

```python
import json

result = {"event_id": "evt_123", "status": "created"}
message = {
    "role": "user",
    "content": [
        {
            "type": "tool_result",
            "tool_use_id": tool_use.id,
            "content": json.dumps(result),
        }
    ],
}
```